In a video studio's asset-management agent, Claude runs several scripts per conversation, and each fetches clip metadata through the studio's tool. The trace viewer groups those fetches under scripts by comparing timestamps, which sometimes puts a fetch under the wrong one.

Programmatic tool calling on the Claude API supplies an exact link. The feature lets supported models such as `claude-opus-5-6` call tools from code, using the code execution tool at version `code_execution_20260120` or later. Each script appears as a `server_tool_use` block with an `id`, and every `tool_use` block that the script triggers repeats that value in `caller.tool_id`:

```json
{
  "type": "tool_use",
  "id": "toolu_xyz789",
  "name": "get_clip_metadata",
  "input": { "clip_id": "c_204" },
  "caller": {
    "type": "code_execution_20260120",
    "tool_id": "srvtoolu_abc123"
  }
}
```

This fetch belongs to the code execution run whose `id` is `srvtoolu_abc123`. The viewer can index runs by `id` and attach calls by `tool_id`.